A front-end developer's build needs Node.js 24, but in his Claude Code cloud session (Claude Code running on a remote VM) the `node` command keeps turning out to be version 22. He is about to script a download of the newer runtime.

Both versions are already installed, and 22 is the default. To use 24, `/opt/node24/bin` has to come first on `PATH` in the same command as `node`, so he can ask Claude to run commands like this:

```bash
PATH=/opt/node24/bin:$PATH node --version
```

The session also includes npm, yarn, pnpm, bun, eslint, prettier, and chromedriver. One caution applies to bun: it is installed, but it has known proxy compatibility issues when fetching packages.

Cloud sessions are offered on Pro, Max, Ultra, and Team plans, and to Enterprise users with a seat that includes Claude Code.